`authorization_servers`, a field in your MCP server's `/.well-known/oauth-protected-resource` response, should hold the tunnel hostname when OAuth is routed through an MCP tunnel on Claude Platform (research preview). The `resource` field beside it uses the tunnel domain too, with the `mcp` prefix:

```json
{
  "resource": "https://mcp.<tunnel-domain>",
  "authorization_servers": ["https://auth.<tunnel-domain>"]
}
```